**Zoom webhook signature verification failure: common causes**

A Zoom webhook signature verification failure shows up as a 401 or an "Invalid signature" error. The webhooks troubleshooting guide in the Zoom plugin for Claude (anthropics/knowledge-work-plugins) names three common causes. First, the HMAC, the keyed hash behind the signature, is computed over a re-serialized body whose whitespace or key order differs. Second, the wrong secret is in use, with the webhook secret and the OAuth secret mixed up. Third, this prefix is not included exactly:

```
v0:{timestamp}:{body}
```